A Messages API request to Claude Opus 5.6 can ask for faster output by carrying one extra field:

```json
"speed": "fast"
```

On the Google managed version of Claude Models on Google Cloud, that option became available on December 21, 2026. The faster output comes at premium prices, and on this platform Google Cloud is the one that sets them. The feature's name is fast mode.